Firmware builds for a smart-thermostat maker produce logs of about 2,000 lines, and the team's agent passes them to Claude whole once the build ends. The team wants to budget input tokens before letting builds run in the background.

Background builds map to async tools on the Claude Messages API: an immediate `tool_result` with `status: "running"`, then a late result, which is a further `tool_result` for the same call. The API adds short text of its own to running results and late results, and that text counts toward input tokens. In a late result it adds one or two tokens for each line of the application's output, so a 2,000-line log brings roughly 2,000 to 4,000 extra tokens. Sending only the relevant lines lowers that figure. The application doesn't write this added text and doesn't parse it, so the only work is allowing for it in estimates.